**Our claims handlers have good ideas but have never touched Git. I assume they'll need Git training before they can submit an intent.md?**

They won't. In Anthropic's AI-native SDLC playbook, contributors who lack Git experience don't have to use Git directly once the intent repository exists. A connector to the version-control system, GitHub for example, lets Claude commit Markdown files on their behalf from claude.ai or Cowork. A handler can therefore brainstorm with Claude, get the idea written up as intent.md (the proto-spec that starts development), and have Claude make the commit. The repository has to be there first: a technical team member sets it up and decides who can write to it.